**We're shipping a live service. The Deploy on AWS plugin gives us a redundant setup out of the box, correct?**

Not by default. Deploy on AWS, a plugin in the Claude plugin marketplace, starts from a minimal setup with dev-sized configurations. For a production workload, specify "production-ready" in your request. The plugin then gives you multi-AZ, redundant configurations in place of the minimal one. Multi-AZ means spread across more than one AWS Availability Zone. A prompt that says only "deploy to AWS" gets the dev-sized default, so a team deploying a live service should add "production-ready" to it.